**We resell Claude access to several companies. How do we tag each API call so it's tied to the right customer?**

Use a user profile, the Claude API's record of an entity your platform serves, such as an end-user of your product or a company you resell access to. Put that profile's `id` in the `anthropic-user-profile-id` request header, and the request is attributed to that entity:

```
anthropic-user-profile-id: uprof_011CZkZCu8hGbp5mYRQgUmz9
```

The header can be sent on three kinds of request: Messages, Message Batches and token counting. The attribution travels as an HTTP header, and its value is the profile's `id`, the string that begins with `uprof_`.